**Keeping an owner from imagining hidden Zapier machinery**

Business owners who hear the word "Zapier" picture Zaps, the standing automations that run on Zapier's side without Claude. If their build actually uses on-demand actions, called only while a skill is running, silence leaves them guessing about what unseen machinery was put in place. A plain sentence addresses this: "no Zaps, nothing runs in the background, Zapier is just the pipe." That suggested line, along with the instruction that Claude announce the mode of each build aloud, comes from the build-connector skill in Anthropic's small-business plugin.